**I assumed Claude's workflow assessment would be a static document with blanks. Was the one in the Claude Academy example interactive?**

Yes. In the Workflow improvement planner example for Claude.ai, the artifact Claude built was a multi-step form with working controls. It tracked progress with a visual progress bar and a percentage. It had conditional inputs, meaning checkboxes that revealed text fields when selected. Back and continue buttons moved the user between sections. An export function generated a comprehensive, formatted prompt that could be copied or downloaded, and that prompt was ready to use with Claude to get workflow improvement recommendations.